An owner of a county records organization wants to check her own usage, but every screen she sees is about other people's accounts. She needs a different view of the Claude for Government web portal, and the links for changing views are in the page footer.

There are three views. The admin view, where she is now, is where owners manage their organization. The account view displays her own account, usage, and sessions. The footer links call it the user view, so she selects **Switch to user view** to reach it and **Switch to admin view** to come back. The third is the tenant view, for the agency's whole deployment. Tenant administrators get an additional footer link, **Switch to tenant view**, that opens it.